Anneke runs a teaching lab where course projects sit in a fixed folder on every workstation, with a second copy on a network share. She wants a link in the lesson notes that starts Claude Code inside the project folder, and she has to decide which path to write.

The `cwd` parameter of a Claude Code deep link, a `claude-cli://` URL that launches a terminal session, sets the working directory. It takes an absolute path:

```text
claude-cli://open?cwd=/opt/course/project1
```

The network share is not an option, because network and UNC paths are rejected. Paths containing `..` segments, such as `/opt/course/../project1`, are rejected too, as are paths with invisible or bidirectional control characters. Anneke writes out the full local path.